**Q: Do EFS transcripts on Amazon Bedrock always include the system prompt and tool definitions, wherever the bucket is?**

They don't. Under Enterprise Frontier Safeguards (EFS), the contents depend on where the S3 bucket lives.

If your platform holds the bucket, create it in the AWS account that makes the requests. In any other account, your transcripts can leave out your system prompt and tool definitions.

If the end customer (the customer to whom you serve Claude) holds the bucket, the transcripts they receive leave out both your system prompt and your tool definitions. In that arrangement the end customer reviews Safety Cases, so keep their users' content out of the system prompt: their reviewers won't see anything placed there.